Choosing channels, assigning funnel roles, or picking first tests are the situations for which Automations.app describes one of its paid advertising skills. In those cases the skill plans pay-per-click (PPC) and paid media over paid search, paid social, and retargeting. It comes with the PPC & Paid Media Skills plugin in the Claude marketplace and is named `ppc-channel-strategy`.